It is the first week of the semester, and a student new to an immigration clinic has just received a tidy write-up of his first client interview from Claude. It looks finished, and he asks himself whether he can drop it in the file and call the task done.

The write-up came from `/legal-clinic:client-intake`, the client-intake skill in the legal-clinic plugin of Anthropic's claude-for-legal repository. The skill does not produce a final document. Its intake summary is a starting point, and it opens with this label:

```
[AI-ASSISTED DRAFT — requires student analysis and attorney review]
```

Three jobs remain for the student: read the summary, correct anything it mischaracterized, and build the analysis from it. The summary's verification prompts help here. They ask him to confirm facts with the client or documents, confirm deadline dates from the actual notice or court document, and treat legal conclusions as starting hypotheses to research.